Three crates and two feature switches stand behind a Rust type that describes a Claude API response. The SDK itself is `anthropic`, the `JsonSchema` derive comes from `schemars`, and `Deserialize` comes from `serde`. For typed structured outputs, where Claude's JSON is returned as the developer's own type in `parsed_output`, the features to turn on are `anthropic/schemars` and `serde/derive`. A single Cargo command covers the whole list for the Claude Rust SDK:

```bash
cargo add anthropic schemars serde --features anthropic/schemars,serde/derive
```